**Partner agreements that protect consumer Claude data abroad**

Anthropic may process data in countries where its partners operate, and it uses legal agreements with those partners to make sure appropriate data protection standards apply. This matters for people on Claude Free, Pro or Max, and for those accounts when they use Claude Code, whenever their data is transferred out of the UK or the European Economic Area (EEA). The terms included in these agreements are Standard Contractual Clauses (SCCs), which Anthropic uses in addition to adequacy decisions.